**Reading tool run times at a gateway**

A value like this tells a gateway that a Bash call took 742 ms and a Read call took 9 ms:

```
Bash=742;Read=9
```

Claude Code attaches it to a conversation's next request after the main session or a subagent runs a batch of tools, listing each call in the order results were collected. Only the earliest entries survive beyond 32 entries or 4 KB. Break the string at `;`, break each piece at `=`, then percent-decode the name. This hint header, available from v2.1.273 and opt-in at custom base URLs via `CLAUDE_CODE_GATEWAY_HINT_HEADERS=1`, is `x-claude-code-prev-tool-durations`.